**Lab: write two Python guards for removing thinking blocks**

This exercise targets Claude API models with preserved thinking, such as Claude Mythos 5.2, where replayed `thinking` blocks are verified against the conversation that produced them.

**Guard 1: the shape of what survives.** The API accepts one unbroken window of the original blocks. You may drop the oldest run, the newest run, or both. Give each block a label of your own, using a single label for adjacent blocks in the same turn, since they count as one. After a compaction block, front trimming starts at the oldest thinking that follows it.

```python
def is_window(original, sent):
    if not sent:
        return True
    if sent[0] not in original:
        return False
    start = original.index(sent[0])
    return original[start:start + len(sent)] == sent
```

With `original = list("ABCDE")`, sending `BCD` passes. `ABDE` does not: D fails because it follows the gap, and E fails after it. A reorder fails the same way.

**Guard 2: how much to strip after a 400.** Normally you remove thinking from the rejected block to the end and retry. Two history shapes require removing every thinking block:

```python
def must_strip_all(messages):
    roles = [m["role"] for m in messages]
    return "system" in roles or any(a == b for a, b in zip(roles, roles[1:]))
```

Save the outcome, so that later requests send the stripped history rather than the refused blocks.

**What Guard 1 cannot see.** Suppose A was dropped, the model then produced F, and a later request sends `ABCDEF`. The labels look contiguous, yet restoring A invalidates F, which was produced while A was absent. Extend the guard to reject any label recorded as removed.